**Q: Found an unlabeled Claude API key in a Managed Agents `limited` sandbox. How do I tell if it's ours?**

First make sure it is not a Claude Code routine token, meaning one your code sends to a `/v1/claude_code/routines/` URL. Never test those, since a valid request starts a run.

For any other key, make a Claude API call with it from outside the sandbox and read the `anthropic-organization-id` response header. Then open Organization settings in the Claude Console (https://platform.claude.com/settings/organization) and note the **Organization ID** of the session's organization, the one that runs the Claude Managed Agents (beta) session. If the header holds a different ID, the key counts as another organization's, except when that ID is on your trusted organizations list.